# Before and after: starting up and running git in Claude Code 2.1.314

Three changes in Claude Code 2.1.314 (October 30, 2026) concern what happens when a session starts or when git runs.

## `/ultrareview`
*Before:* the workspace trust check ahead of git was the behavior of `claude ultrareview`, the command-line form.
*After:* the `/ultrareview` slash command was changed to do the same, checking workspace trust first and running git only afterward in that order.

## `git grep` on macOS
*Before:* a memory leak had been reported in macOS's regex library, affecting files that aren't valid UTF-8.
*After:* `git grep` was changed to use the C locale in most of the commands that Claude runs, in order to avoid the leak. The change was listed for macOS, and it covers most of Claude's commands rather than every one.

## Cloud session setup scripts
*Before:* when a setup script exited with an error, the cloud session failed to start.
*After:* cloud sessions from the web, desktop and mobile apps were changed to start despite the error.

## Reading the three together
The changes move in different directions. `/ultrareview` gained a check that comes before its git commands. Cloud sessions lost a stopping condition, which means a session opened from the mobile app, for example, may be running even though its setup script exited with an error. The `git grep` change added no gate and removed none; it altered the locale that the command runs under.